**Q: We route Claude Code through a gateway and see "The response stopped arriving", yet our logs show keep-alive pings still flowing. Is it a false alarm?**

It may be, depending on your version. The message means the connection stayed open but stopped delivering data, so the streaming idle watchdog aborted it. Before v2.1.222, Claude Code counted only parsed response events on gateways reached through `ANTHROPIC_BASE_URL` or `ANTHROPIC_AWS_BASE_URL`, so it could report this failure while the server's pings were still arriving. Upgrading stops those spurious timeouts on those routes. Gateways reached through a provider base URL such as `ANTHROPIC_BEDROCK_BASE_URL` aren't wrapped by the byte watchdog. Versions before v2.1.227 worded this message `Response stalled mid-stream`.